Scopes on an Enterprise Admin API key decide which Claude Enterprise (claude.ai) user management requests it can make. For members and invites, `read:members` covers `GET`, and `write:members` covers `POST` and `DELETE`. For groups, the pair is `read:rbac_groups` and `write:rbac_groups`, split by method in the same way. One more scope crosses these lines for reads: `read:org_audit` is read-only and can call every user management `GET` endpoint.